**Q: Found an `sk-ant-admin01-` secret in our vault. What could someone do with it?**

That prefix marks a Console Admin API key. It manages the Claude Console organization it was created in and has no scopes, so its holder can call:

- the Admin API (members, invites, workspaces, Developer API keys)
- the Usage and Cost Analytics API and the legacy Usage and Cost API
- the Rate Limits API
- the Claude Code Analytics API
- the Compliance API Activity Feed, only if the Compliance API was enabled before the key was created
- the Safety Cases API, if it was available at creation

It can't call Claude or manage service accounts and federation, and by default it can't perform sensitive actions such as inviting members.